**Q: I'm new to building MCP servers in Python. What does a tool that Claude can call actually look like in code?**

With the MCP Python SDK, a tool is a Python function with the `@mcp.tool()` decorator above it. Here is the top of a tool that searches for meeting rooms:

```python
@mcp.tool()
async def find_available_rooms(
    day: date, hour: int, people: int = 1
) -> dict[str, Any]:
    """Find rooms that are available for one hour and seat enough people."""
    ...
```

The function has a name, inputs with type hints (a hint such as `int` in `hour: int` says what kind of value the input takes), and a docstring, which is the text in triple quotes. The SDK builds the tool definition that Claude reads from those three parts. The `...` stands for your own logic, which Claude never sees.